**Q: Checking before I write my null handling for Claude Tag: once I pass `include_inherited=true`, every member of the setting sources object is non-null, correct?**

Correct. With `include_inherited=true` in the beta Claude Tag API, no member of `BetaClaudeTagSettingSources` is null. That object reports the settings level each value in `settings` comes from, and a value that no settings level sets has `default` as its source. The guarantee depends on the parameter: without `include_inherited`, a setting that the Slack channel or workspace does not store has null, or an empty list for `instructions`. It also covers only the sources object, because some values in `BetaClaudeTagSettings`, such as `model`, can still be null.